`meetingService->Get[Feature]Controller()` is the call pattern for obtaining a controller in the Zoom Windows Meeting SDK, with `[Feature]` replaced by the feature's name. The Zoom plugin's guide in anthropics/knowledge-work-plugins says to check the result for `nullptr`, since the controller might not be available. After the check, code registers a listener with `controller->SetEvent(new YourListener())` and calls controller methods to use the feature.

```cpp
IMeetingAudioController* audioCtrl = meetingService->GetMeetingAudioController();
if (!audioCtrl) return;
audioCtrl->SetEvent(new AudioEventListener());
audioCtrl->JoinVoip();
```